Built-in browser is the organization setting that turns Claude Cowork's own browser on or off for a Team or Enterprise organization. Changing it takes two steps. Sign in to Claude as an Owner or Primary Owner, then find Built-in browser in Organization settings and turn it on or off. The setting may not be listed until the gradual rollout reaches the organization.